A DevOps engineer at a ticketing startup is automating releases for her company's Zoom Contact Center setup. Her pipeline brings in a new flow, attaches entry points to it, makes it live, and removes the old version.

She checks the granular scopes reference in the partner-built Zoom plugin, kept in Anthropic's knowledge-work-plugins repository, which lists the OAuth scope (permission string) behind each Zoom API endpoint. Changes to flows are spread across three scopes on the `flow` resource:

- `contact_center:write:flow:admin`: import a flow, add flow entry points.
- `contact_center:update:flow:admin`: edit a flow, publish a flow.
- `contact_center:delete:flow:admin`: delete a flow, remove flow entry points.

Publishing counts as an update, so the write scope that allows importing does not cover it. Her pipeline imports, publishes and deletes, which means it requests all three scopes.